**Irreversible steps in tearing down a Claude organization configuration**

Archiving by the Anthropic Terraform provider is permanent, so check what a teardown includes. A workspace takes its Developer API keys into the archive, and a service account takes its service account keys; the resources are `anthropic_workspace` and `anthropic_service_account`. Federation issuers and rules (`anthropic_federation_issuer`, `anthropic_federation_rule`) are archived for good as well. An OpenTelemetry destination, `anthropic_telemetry_destination`, is deleted outright. The command behind all of these is `terraform destroy`, which stops with an error on any resource whose deletion protection is on. That protection exists on some resources and starts out on.